**A conversation between two engineers about replays**

Priya was reviewing error logs from an agent that used async tools on Messages API message threads (beta header `message-threads-2026-08-12`). Several continue requests, the ones that send only new messages, had failed with a 404 `thread_not_found` while delivering a late result, the output of an async call sent on a later request.

"These threads weren't idle," she said. "Why refuse the result?"

"Some threads don't accept late results at all," Tomas answered. "Nothing marks them in advance. That 404 is how you learn."

"So the result is stuck?"

"No. We keep our own copy of the conversation. Send all of it, result included, with `"thread": {"type": "create"}`. That's a replay. Any result that works on a request without `thread` works on a create request."

"And afterwards the conversation is back to small continue requests."

"Maybe. The new thread can expire like the old one, and on some threads the next result hits the same 404, and the one after that. The replay code has to be able to run repeatedly."

Priya pointed at another branch. "Here we leave a response out, and the async tools procedure for that says to change the last `user` message we sent. Can a continue request overwrite it?"

"A later request on a thread can't change an earlier message. Edit the message in our copy, then replay the copy into a new thread."

"Two problems, one function."

"One function with different inputs," Tomas said. "After a 404, it gets the history plus the result. After a left-out response, it gets the edited history."